**`GET /metrics` on the self-hosted runner**

`GET /metrics` is where each Claude Code self-hosted runner serves Prometheus metrics. It uses the same port as the runner's `/healthz` endpoint, the configured health port. A runner is the process that executes Claude Code cloud sessions on your hosts in a self-hosted environment, which is in public beta on Team and Enterprise plans. One series exposed there is `claude_code_self_hosted_runner_active_sessions`, the number of sessions currently running.